**An inventory status that claims too much**

The device inventory at a civil-engineering firm flips a workstation to "disconnected from Claude" as soon as its user is logged out remotely. The developer behind it notices that one drafter's workstation is linked to Cowork and wonders whether the label is right.

For that link, the label is wrong. Computers linked to Cowork stay linked after the Claude Enterprise Admin API's sign-out request, which is in beta and needs the `write:members` scope. In the Python SDK, which adds the beta header:

```python
client = anthropic.Anthropic()

user = client.beta.organization.users.sign_out("user_01AbCdEfGhIjKlMnOpQrSt")
```

A 200 from this call means that the person's sign-in sessions and trusted devices have ended, along with the OAuth tokens issued for this organization. The inventory can record those as ended and should track the Cowork link as a separate item that the request leaves in place.